**Q: I've been treating the /alts-brief output as my own prep, not something cleared to hand a client. Have I got that right?**

Yes. The /alts-brief skill in Anthropic's Claude for Financial Advisors plugin describes what it produces as an advisor-facing prep document, not pre-cleared client communication. It is written to get the advisor ready to review a household's alternative investments.

If any part of the brief will be shared with the client directly, the skill instructs Claude to recommend running it through /compliance first. The condition is "any part", so the recommendation applies to an excerpt as much as to the complete brief.